**Falling back to `workspace_user` in the default workspace**

A service account that ends up with an implicit `workspace_user` membership in the default workspace after a delete request is showing expected behavior. Removing its explicit default-workspace membership row does not take it out of that workspace, and the implicit membership applies again. The Claude API call that has this effect is `DELETE /v1/organizations/workspaces/{workspace_id}/service_accounts/{service_account_id}`, known as Delete Service Account Workspace Member.